`IZoomVideoSDKRecordingConsentHandler*` is the pointer that accompanies the recording status notification in the Zoom Video SDK for Windows. When it is non-null, the cloud recording example in the partner-built Zoom plugin in Anthropic's `knowledge-work-plugins` repository accepts recording consent automatically by calling `accept()`:

```cpp
if (handler) {
    // Automatically accept recording consent
    // In production, you may want to prompt the user
    handler->accept();
    std::cout << "Recording consent accepted" << std::endl;
}
```

A comment in the code notes that a production app may want to prompt the user instead.